**Tuning prompts and descriptions against an eval**

When a subagent is folded into the main agent, its job becomes a skill and tools that the main agent loads on demand. A prompt, a skill or a tool description can be tuned by measuring it against an eval, meaning a set of tasks with scores. For that tuning job, the `single-agent-loop` skill in Anthropic's single-agent-loop-kit repository points to an existing command, `/claude-api hillclimb`, where it does better than the skill's own step files.